**Q: I run a small shop, and some months I just want to see what's off in my books without a new forecast or anything being sent around. Can Anthropic's small-business plugin do only that bit?**

It can. That is the one case where the plugin's month-end-prep skill is meant to be used directly: the owner wants the reconciliation alone, with no forecast refresh and no distribution. The skill lists four example requests for this: "just reconcile, no packet," "what's missing from the books," "flag the duplicates and missing receipts," and "write the P&L narrative for this month" (P&L meaning profit and loss). Asking to close the month or the books goes to the `/close-month` command instead, which runs month-end-prep and then refreshes the forecast and distributes the packet.